Every request from a pharmacy chain's shift-handover summarizer to the Claude API comes back as `401` `authentication_error`. The developer has added a retry loop and extra logging around the call, and neither explains the rejection.

The service signs in through Workload Identity Federation: Idira Secure Workload Access (SWA) issues it a JWT-SVID, a short-lived JSON Web Token carrying its SPIFFE ID, and the service exchanges that token for an Anthropic access token. The **Authentication events** tab in the Claude Console (https://platform.claude.com/keys/workload-identity?tab=history) lists those exchanges and gives the reason that one failed.

Open the tab, find the failed exchange and read its reason. Reasons such as `jwt_issuer_mismatch`, `jwt_kid_not_in_jwks`, `match_subject_prefix` and `jwt_lifetime_too_long` each have their own fix, so the reason decides what to change.